A solutions architect has to list the services a client must build and run for bulk Zoom scheduling, along with the storage and queue options for each.

The reference topology in the Zoom plugin's distributed meeting architecture (anthropics/knowledge-work-plugins) has three groups. First, an API Gateway feeds a Meeting Command Service, which uses an idempotency store (Redis/Postgres), a token broker, the Zoom REST API and an outbox/event bus. Second, Webhook Ingress runs signature verification and URL validation, then passes events to a queue (Kafka/SQS/Rabbit), on to projection workers, and into a meeting state store. Third, Recovery Services comprise a retry worker, a reconciliation poller that does a REST pull, and a dead letter reprocessor.

The first group corresponds to the architecture's command plane, the second to its event plane, and the third carries its fallback and dead letter handling.